Turning auto-accept for file edits on or off in Claude Code took one key combination, Shift + Tab. Completing the name of a file or folder took a press of Tab alone. Both shortcuts were added in version 0.2.47 of Claude Code, the agentic coding tool from Anthropic that lives in the terminal and is driven by natural language commands.